`CLAUDE_CODE_OAUTH_TOKEN`, `ANTHROPIC_BASE_URL`, `CLAUDE_CODE_USE_BEDROCK`, `CLAUDE_CODE_USE_VERTEX` and `CLAUDE_CODE_USE_FOUNDRY` each override or bypass Claude Code's `/login` command. Teams migrating from Claude Console to Claude Enterprise should check for all five before developers sign in to the Enterprise organization. The shell environment is only one hiding place. Claude Code's own settings files have an `env` block that can hold credentials as well, in the user-level file and in files inside repositories:

```text
~/.claude/settings.json
.claude/settings*.json
```